**Q: So if I'm not a lawyer and I admit no attorney has seen my launch, the product-legal launch review just refuses and leaves me with nothing to work from?**

It withholds the clearance, but it does give you something. When a non-lawyer user hasn't reviewed the launch with an attorney, the launch-review skill in Anthropic's claude-for-legal repository tells Claude to generate a 1-page brief to bring to one. The brief summarizes the launch, the findings by category, any open questions and the residual risk after conditions. It also lists the three things to ask the attorney before the launch goes out. A "Clear to ship" or "Ship with conditions" call still waits for an explicit yes that an attorney has reviewed the launch.